A server tool differs from a client tool on the Claude API in where the work is done. Claude runs a server tool internally and incorporates what it returns directly into the response, so no additional user interaction is required. Web search is one such tool. With a client tool, by contrast, your code reads the `tool_use` block, runs the tool, and sends a `tool_result` block back in a new request.